**Here's my situation: in the creator's photo she has a crystal in her mouth, and for the next segment I want it gone. That's a fairly big change, but I'm guessing I should still try editing the photo before generating a new one?**

Yes, try the edit first. The QuickDesign skill treats this as a significant state change and still tells Claude to use an edit-style prompt with `nano-banana-2` if possible, meaning one that modifies the supplied avatar image instead of rendering a new frame. Its example wording, with `@Image1` as the avatar, is:

```
Edit @Image1: change her mouth to closed and relaxed (no crystal).
```

Claude should escalate to a compose-style prompt, which generates a fresh image inspired by the references, only if `nano-banana-2` refuses to honor the edit.